The error code `output_file_too_large` in the Claude Messages API belongs to bash code execution results. It is one of five permitted values for that object's `error_code`, together with `execution_time_exceeded`, `too_many_requests`, `unavailable` and `invalid_tool_input`. The object appears as the `content` of a `bash_code_execution_tool_result` block, where its type is `bash_code_execution_tool_result_error`.

```json
{
  "type": "bash_code_execution_tool_result",
  "tool_use_id": "TOOL_USE_ID",
  "content": {
    "type": "bash_code_execution_tool_result_error",
    "error_code": "execution_time_exceeded"
  }
}
```